Maintainers in the Model Context Protocol (MCP) project steward specific areas, such as SDKs, documentation or Working Groups. They decide matters in their own area independently and escalate to the Core Maintainers, who steer overall project direction, when that is needed. A Maintainer has write access to the repositories of their respective area.